Eight retailers' sales lines crowd one graph on a market analyst's slide, and the key covers part of the data. His market-share pie forces readers to look away from the slices to find the numbers.

The chart rules of the competitive-analysis skill in Anthropic's anthropics/financial-services repository tell Claude how to handle each issue. The legend, the key that identifies each series, stays inside the chart boundary and does not float over the plot area. It goes on the right side for pies (≤6 slices) and at the bottom for line or bar charts (≤4 series). More than 6 series are split into multiple charts or put in a table, so the eight retailers would not share one graph. Pie charts show percentages on the slices, not just in the legend.